**MCP tool errors in Claude Code cloud sessions (2.1.326)**

MCP tool errors in cloud sessions were improved in Claude Code 2.1.326 on November 16, 2026. The change covered a specific case: an MCP tool call that went through the session's proxy and was cut off after it had already been sent. For such a call, the error told Claude that the outcome was unknown.